Putting a service account into a workspace means a POST to `/v1/organizations/service_accounts/{service_account_id}/workspaces`, which returns a `BetaServiceAccountWorkspaceMember`. A GET on that path returns the account's memberships as `Page<BetaServiceAccountWorkspaceMember>`. Ending a membership takes a DELETE on that path plus `/{workspace_id}` and returns `WorkspaceRemoveResponse`. In the Anthropic Rust SDK, these are `add(WorkspaceAddParams)`, `list(WorkspaceListParams)` and `remove(WorkspaceRemoveParams)` on the beta resource `client.beta().organization().service_accounts().workspaces()`.

```rust
// params is a WorkspaceRemoveParams
client.beta().organization().service_accounts().workspaces().remove(params).await
```